AI used to screen, monitor or evaluate employees often carries more risk than AI that faces customers, according to the guidance Claude follows when classifying proposed AI use cases. For that reason, a user who suggests that a tool is safer because it stays inside the company should be told that internal scope leaves the analysis unchanged. The position appears as the "It's just internal" edge case of use-case-triage, a skill in the ai-governance-legal plugin of Anthropic's claude-for-legal repository.